**`mv` and `install` don't update a running MCP tunnel proxy**

`mv` or `install` can replace a TLS file on disk, but the running proxy of a Claude Enterprise MCP tunnel doesn't see the replacement. After each renewal or new certificate authority (CA), update added Docker Compose hosts one at a time:

1. Copy `data/tls.crt` and `data/tls.key` from the first host.
2. Give both files owner `65532` and mode `0600`, and delete any transfer copy.
3. Create both containers again.